# Design note: the role behind a Claude Tag channel manager

In Claude Tag (Claude in Slack) on the Enterprise plan, a channel manager sets up Claude in specific channels without being an Owner. The feature rests on three pieces: a custom role, a group, and each member's access level.

**The role.** It's created when a channel receives its first manager. Its name is **Channel managers** plus the channel's name and ID, and it grants **Claude Tag channel setup**. A member gets nothing from it unless they're on the **Custom roles** access level.

**The group.** A person added individually lands in the channel's default group. Picking an existing group from `claude.ai/admin-settings/groups` suits a team responsible for many channels, because one group can manage several. Picking a group never alters anyone's access level, so its members need **Custom roles** by some other route.

**The level.** Access levels can change while the role and group persist. Suppose identity provider management is enabled after managers were added. The next sync assigns every member's level from the group mappings, and hand-moved managers read **Not in effect** until a mapped group covers them. Nobody has to be added a second time.

**A constraint to respect.** The role should stay assigned to its channel with **Claude Tag channel setup** as its sole permission. Once its permissions are edited on the Roles page, the channel's **Add managers** list no longer recognizes it and blocks both additions and removals, showing a notice that points to the Roles page. Restoring exactly that one permission repairs it, with the group and members intact. Extra permissions go in a separate role.